# Worked example: returning a custom tool's result to a Managed Agents session

A shop's support agent runs on Claude Managed Agents, a beta of the Claude API, and has a custom tool that looks up orders. The session emits an `agent.custom_tool_use` event, and the application performs the lookup.

The application takes the id straight from that event. The id can also turn up in `stop_reason.event_ids` on a `session.status_idle` event, but that event might be much delayed or might never arrive. The id goes into `custom_tool_use_id`, which accepts 1 to 128 characters, in a `user.custom_tool_result` event:

```bash
curl https://api.anthropic.com/v1/sessions/$SESSION_ID/events \
    -H 'Content-Type: application/json' \
    -H 'anthropic-version: 2026-10-21' \
    -H 'anthropic-beta: managed-agents-2026-04-01' \
    -H "Authorization: Bearer $ANTHROPIC_API_KEY" \
    -d '{
          "events": [
            {
              "type": "user.custom_tool_result",
              "custom_tool_use_id": "<agent.custom_tool_use event id>",
              "content": [
                {"type": "text", "text": "Order #1234 has shipped."}
              ],
              "is_error": false
            }
          ]
        }'
```

The headers `anthropic-version` and `anthropic-beta` (an array of beta names) are optional for this endpoint, as is a third, `anthropic-workspace-id`, which is not used here.

`content` is optional too. Besides text, it can hold image, document or search result blocks. Had the lookup failed, the application would set the optional `is_error` boolean to `true`. The `user.tool_result` event for `self_hosted` environments has these same two fields.

Suppose the application also wants to attach a system message event, on a model that accepts mid-conversation system messages. It would go second in `events`, because a system message must be the final event and must come immediately after the `user.custom_tool_result`, `user.tool_result` or `user.message` it accompanies. A request can carry no more than one.